A developer runs a trivia app whose system prompt ends with "answer directly without deliberating." On Claude Fable 5.1 the replies came back with little or no reasoning. After the switch to Claude Fable 5.2 (`claude-fable-5-2`) on the Messages API, the model reasons before answering, although the line is still there.

This is a known behavior difference. Claude Fable 5.1 usually follows a prompt line that asks for less thinking. In Anthropic's testing, such a line didn't stop Claude Fable 5.2 from thinking at `medium` effort and above.

The control that fits is the effort parameter, which sets how deeply the model thinks. Remove the line from the prompt and lower the effort level. The default on Claude Fable 5.2 is `high`. Switching thinking off isn't an alternative: adaptive thinking is always on, and `thinking: {type: "disabled"}` returns a 400 error.